**Q: Can I put a Claude chat artifact on my own website instead of sending a link?**

Yes, once it's published. Publishing is available for legacy artifacts, made in a chat, on Free, Pro, Max, and Ultra plans. After you click "Publish," click "Get embed code," which gives you code to paste into another website.

Fill in the Allowed domains field too. It lists the websites that can embed your artifact, and when there are several, you separate them with commas. For example, if the artifact should appear on both your blog and your portfolio site, enter both in that field with a comma between them.